**`bash_20250124`: version string and status**

`bash_20250124` identifies the current version of the bash tool, the Anthropic-provided Claude API tool through which Claude requests shell commands for an application to run. The tool's status is stable. The version string is the value of the `type` field in the tool definition, next to the name `bash`:

```json
{"type": "bash_20250124", "name": "bash"}
```